**I'm new to Claude for Teachers and a bit curious about the opening of a lesson. In the `k12-lesson-plan-creation` skill's grades 3–5 ELA plans, what happens at the start, and how do students read the text?**

Two phases open the grades 3–5 English language arts arc in Anthropic's `k12-lesson-plan-creation` skill. The Launch activates prior knowledge with one focused prompt and lets students grapple with the text fresh. Close Reading follows, using the anchor text, meaning the lesson's central text, at grade-level complexity with no leveling. Students read it twice. The first read is for gist, and the second read carries an assigned annotation purpose, so students mark up the text with a given aim in mind.